**Question:** I'm working with agents through Anthropic's beta API on Amazon Bedrock, and I want to see all the versions one of my agents has. Is there a call for that, and do I need to POST a query to get them?

**Answer:** There is a call, and it uses GET, not POST. Anthropic's beta API reference for Amazon Bedrock names the endpoint List Agent Versions:

```
GET /anthropic/v1/agents/{agent_id}/versions
```

The `{agent_id}` segment is a path parameter, so you replace it with the ID of the agent you care about. The request then lists the versions of that agent. In this Amazon Bedrock form of the endpoint, the path begins with `/anthropic/v1/` and ends with `/versions`.